**A response got cut off mid-block and I found the leftover in `incomplete_content`. I should append it to the conversation so Claude can finish, shouldn't I?**

No. Items from `incomplete_content` must not be sent back in a request. In the beta Messages API (`POST /v1/messages`), this optional array holds the block that was omitted from `content` because the response stopped before that block was finished.

An empty array, `[]`, means either that no block was left out or that the block isn't shown. When streaming, the array is also `[]` in the `message_start` event, so it can't be read from there. A streaming client assembles the list itself from the block that closes with `incomplete: true`.